A head of legal has decided that her team should lean more cautious, and she wants the drafts from their AI privacy assistant to reflect that.

The setting she needs is risk posture, in the practice profile of the privacy-legal plugin from Anthropic's claude-for-legal repository. It takes one of three values: conservative, middle or aggressive. It bears on processor obligations, cross-border transfers and retention.

She changes it by running `/privacy-legal:customize` and picking Risk posture. The skill tells Claude to explain the downstream effect before writing the change, and its example for moving from middle to conservative reads: "I'll flag more activities for PIA escalation, recommend stricter SCC clauses, and be more conservative on retention." A PIA is a privacy impact assessment, and SCCs are standard contractual clauses.